**Q: I sat through plenty of orientations that were one long monologue. Is the legal-clinic plugin's onboarding like that?**

It is designed to work differently. The ramp skill in Anthropic's legal-clinic plugin (anthropics/claude-for-legal) instructs Claude: "Don't lecture — check understanding." Claude is meant to put questions to the student as it covers the clinic's procedures. The skill's sample question is: "So if a client comes in with an eviction notice but also mentions they're undocumented, what do you do?" The expected answer has two parts. Both issues get noted in intake. The immigration question may then need a referral or a flag to the professor, and which applies depends on the clinic's scope.